The Messages API supports fine-grained tool streaming with the status Available for all models, and it is the only API listed for the feature. Within a streaming Messages API response, a tool that has `eager_input_streaming` set to `true` delivers its input through the same events as standard tool use: `input_json_delta` events, each carrying a `partial_json` string fragment. The difference is that Claude's output is neither buffered nor validated by the server, so the assembled string might not parse as JSON.